**I'm pretty new to Claude Code. I set a `/goal`, and Claude kicked off a subagent in the background and then ended its turn. Do I have to watch for the subagent to finish and then type something so Claude notices?**

No prompt is needed. While a `/goal` (a completion condition Claude keeps working toward) is active, Claude Code hands the result of finished background work to Claude as a new turn. This applies to subagents and to background shell commands alike. Claude picks up the output in that turn and carries on. The goal's evaluation, which Claude Code skips for turns that end with background work still running, happens at the end of the next turn that finishes with nothing running.